**Q: Want to look at individual genes after veloVI, not just the whole embedding. Options?**

For gene-level analysis, the veloVI reference in the scvi-tools skill of Anthropic's bio-research plugin (knowledge-work-plugins repository) shows velocity phase portraits and gene dynamics. Phase portraits are drawn with scVelo's `scv.pl.velocity` for a list of genes, using the `veloVI_velocity` layer of the AnnData object `adata`. Gene dynamics plot each gene's expression against `veloVI_latent_time`, the pseudotime from velocity, with Scanpy's `sc.pl.scatter`, colored by cell type. The example genes are SOX2, PAX6, DCX and NEUROD1.

```python
genes = ["SOX2", "PAX6", "DCX", "NEUROD1"]

scv.pl.velocity(
    adata,
    var_names=genes,
    vkey="veloVI_velocity",
    colorbar=True
)

for gene in genes:
    fig, ax = plt.subplots(figsize=(6, 4))

    sc.pl.scatter(
        adata,
        x="veloVI_latent_time",
        y=gene,
        color="cell_type",
        ax=ax,
        show=False
    )
```